**`network.allowRead` and `network.allowWrite` hosts in srt**

A host named in `network.allowRead` or `network.allowWrite`, the request-rule allow lists of the Anthropic Sandbox Runtime (srt), does not need its own `allowedDomains` entry. Two conditions come with that. Masked credentials still go by `allowedDomains`. And when a request goes to such a host but neither list covers it, srt asks about it, regardless of what `allowedDomains` says.

```json
{
  "network": {
    "allowedDomains": [],
    "deniedDomains": [],
    "tlsTerminate": {},
    "allowRead": ["docs.example.com"],
    "allowWrite": ["git.example.com"]
  }
}
```